A `ToolError`, thrown from a tool's `run` function in the Anthropic TypeScript SDK's beta tool helpers to report a failure to the model, has no room for images. The Claude API rejects an error result unless its content is a string or text blocks. A tool that should show the model a picture of what failed therefore returns the image from `run` and throws nothing. In this fragment, `result.screenshot` is base64 PNG data produced by the application:

```typescript
// Inside run
return [
  {
    type: "image",
    source: { type: "base64", data: result.screenshot, media_type: "image/png" }
  }
];
```